After a flower-delivery company's hourly bouquet-suggestion agent produced odd output, the team put its timetable on hold. Now a fix is ready, and the developer wants one trial without letting the hourly cycle restart. The plan so far is to resume, wait for a firing, and quickly halt again.

That dance is unnecessary in Claude Managed Agents (beta). PauseDeployment suppresses only the scheduled triggers of a deployment, the object that runs an agent on a cron schedule. Manual runs are still allowed, so this request starts a run immediately even while the deployment is paused:

```
POST /v1/deployments/{deployment_id}/run
anthropic-beta: managed-agents-2026-04-01
```

The operation is RunDeployment, available as `client.beta.deployments.run` in the Python and TypeScript SDKs. Once the trial looks right, `POST /v1/deployments/{deployment_id}/unpause` resumes the schedule from the next occurrence, with no backfill.